Screening job applicants for a small business can go wrong in three broad ways: the shortlist can be unfair, it can be impossible to defend, or candidates can be treated in a way that costs the business owner their reputation. Anthropic lists failure modes of these kinds, each paired with a bad and a good way of handling it, in `small-business/skills/hiring-screener/reference/gotchas.md`. That file is reference material for the hiring-screener skill, part of the small-business plugin in the anthropics/knowledge-work-plugins repository on GitHub.